**The Claude API's CORS 401 on my account ends with "because of its settings", but a colleague elsewhere saw "because of custom retention settings". Do those mean different things?**

They do. Both messages start with `CORS requests are not allowed for this Organization`, and the ending tells you what kind of setting is blocking requests sent directly from a browser.

- `because of custom retention settings` shows up only when a data retention arrangement is the cause, zero data retention (ZDR) being one example.
- `because of its settings` covers every other setting that blocks browser requests.

So your block comes from something other than a retention arrangement, while your colleague's comes from one. The remedy is identical in both cases: send the Claude API request from your own back end, since altering the browser request can't fix it.